**Q: We revoked a Claude Code token by pasting the token itself, and the Compliance API log labels it as a different kind of credential than it was. Did the revocation hit the wrong thing?**

The mislabel doesn't mean that. When a revocation is submitted as a pasted credential, the `claude_code_credential_revoked` activity in `GET /v1/compliance/activities` records it by that credential's unique identifier, in the `jti` field. The `credential_type` field, which names the kind of credential, is only best-effort in this case and may be inaccurate. Neither the recorded `jti` nor the revocation itself is affected by a wrong kind.

When matching such an event to the credential you pasted, rely on `jti` and treat `credential_type` as a hint.